**Following the Claude apps gateway on AWS walkthrough by script**

Deploying Claude apps gateway on AWS is covered by a walkthrough at https://code.claude.com/docs/en/claude-apps-gateway-on-aws. A reader who would prefer a scripted version has one available: the whole walkthrough, start to finish, has been written up as a script that works via the `aws` CLI. That script is `setup.sh`, found in the anthropics/claude-code GitHub repository under `examples/gateway/aws`. It belongs to a set of example files that users are meant to adapt to their own environment.